**When to use `/code-review ultra`**

`/code-review ultra` is the Claude Code command to run before merging a substantial change. It starts ultrareview, a research preview feature in which a fleet of reviewer agents examines the change in a cloud sandbox, giving a deeper pass that catches issues a local review might miss.

```text
/code-review ultra
```

It requires a claude.ai account. On Amazon Bedrock, Google Cloud's Agent Platform, and Microsoft Foundry, ultrareview isn't available and the command performs a local review instead.